# Prompt review: asking Claude Cowork for a manager review skill

An HR administrator has put a performance framework, rating definitions and a review template in a working folder that Claude can access. The first draft of the request reads:

```text
Help our managers write performance reviews.
```

**Comment 1: ask for a process.** Request a skill, a reusable process that managers run by name. You then author it once and every manager inherits the same steps.

**Comment 2: give the order.** Name the stages in sequence: gather input, score, then draft. Claude learns the order that your cycle instructions expect, and the skill matches the process managers were already trained on.

**Comment 3: state what must not be made up.** Require verbatim rating definitions and forbid invented criteria. The skill then stays tied to the document in the folder, which lets calibration compare like with like.

With those three comments applied, the request becomes the recommended prompt:

```text
Help me build a /manager-review skill for our managers. The skill should walk a manager through gathering input, scoring against our competencies, and drafting the review in our template. It should quote our rating definitions verbatim and never invent criteria that aren't in the framework.
```

Two optional improvements remain.

**Comment 4: supply a model to follow.** Drop an example you like into the working folder, and Claude matches its structure and voice.

**Comment 5: ask where the doubts are.** Append this phrase to the prompt so you know which parts of the draft to check first:

```text
flag anything you're not confident about
```